"My role includes organization administration, so why does my terminal login seem to lack it?" wonders the founder of a knitting-pattern marketplace. He ran a plain `ant auth login` with Anthropic's `ant` command-line tool and expected his full rights on the Claude API to come along.

A login requests a set of OAuth scopes, the permissions that its tokens carry, and the default set leaves out privileged ones such as `org:admin`, which organization-administration endpoints need. They have to be requested explicitly. The `--admin` flag (`ant` 1.39.0 or later) adds `org:admin` to the scopes already requested, whereas `--scope "org:admin"` asks for it alone and can't call Claude. The server grants it only if his role has it. To see what the active token carries, he runs:

```sh
ant auth status
```